**How to Print Diagnostics When a Slash Command Fails**

These steps follow the "Diagnostic command" template in the marketplace reference of the command-development skill, part of the plugin-dev plugin in the repository anthropics/claude-plugins-official. The template is intended for Claude Code slash commands distributed to other people, and its output is meant to help debug a failed operation.

1. State that the operation could not complete, and open a block of diagnostic information.

2. Describe the environment with four items: the platform, the shell, the working directory and the command together with its arguments.

```markdown
Environment:
- Platform: $(uname)
- Shell: $SHELL
- Working directory: $(pwd)
- Command: /command $@
```

3. Check common issues. The template tests for a Git repository, for write permission in the current directory and for a required file, which is `config.yml` in the example.

```markdown
Checking common issues:
- Git repository: $(git rev-parse --git-dir 2>&1)
- Write permissions: $(test -w . && echo "OK" || echo "DENIED")
- Required files: $(test -f config.yml && echo "Found" || echo "Missing")
```

4. Finish by asking the user to include the diagnostics when seeking support.

The platform line prints the output of `uname`. The same reference shows how that output corresponds to platforms in a separate cross-platform example, whose frontmatter sets `allowed-tools: Bash(*)`. There, `case "$(uname)" in` treats `Darwin*` as macOS, `Linux*` as Linux and `MINGW*|MSYS*|CYGWIN*` as Windows, while the catch-all `*` yields Unknown.